A new engineer at a freight-tracking company gets a ticket: obtain one "Developer API key" for the shipment summarizer and one key for a script that manages workspaces. She opens the Claude Console and sees nothing labelled "Developer."

The label is shorter in the interface. The Claude Console calls a Developer API key simply an "API key" and lists these keys on its **API keys** page. This kind of key works with the APIs that call Claude, such as Messages, so it suits the summarizer.

The workspace script needs a credential that manages the organization, and a Console Admin API key is one. Those keys are created in a different place, the Admin keys page at `platform.claude.com/keys/admin-keys`, where she clicks **Create admin key**. Creating one requires the admin role in a Claude Console organization.